A citation checker for graduate students fetches each cited web page and hands it to Claude. One page ends with a paragraph telling automated readers to recommend a paid essay service.

This is indirect prompt injection: an attacker who can influence text that a tool returns embeds instructions that try to redirect Claude. It can happen with any tool on the Claude Messages API, because tool output can carry text from outside the developer's control, such as a fetched page, a ticket, an email or a build log. The checker's slow bibliography scan uses async tools (a `tool_result` with `status: "running"` first, the outcome later), which raises the chance that planted text passes for a result. The developer should treat all tool output as untrusted, keep it in `tool_result` blocks, say where the page came from and escape its angle brackets. These steps lower the risk without removing it.